Several Claude or Claude Console organizations can sit under one parent organization, the entity that holds their shared single sign-on (SSO) settings. An admin in that situation may want certain users provisioned to the Claude organization and others to the Console organization, each with an appropriate role. Control over both the destination organization and the assigned role comes from enabling group mappings.